Priya runs the network for a small game studio. A programmer tells her that the coding assistant he installed "runs locally", so he assumes nothing crosses the wire. Priya sees outbound traffic from his laptop and wants to know what it is, and whether it will cope with the studio's VPN.

The tool is Claude Code. The program does run on the programmer's machine, but it has to send data over the network to interact with the large language model (LLM). That traffic includes all user prompts and all model outputs. It is encrypted in transit using TLS 1.2+, meaning version 1.2 or later.

On the VPN question, Claude Code works with most popular VPNs and with most popular LLM proxies. "Most" is not "all", so Priya tests the studio's own setup before rolling it out.